**Finance wants Claude Code spend on its own, separate from chat and everything else. Does the cost API lump all products together?**

By default it includes every product, but you can narrow it. The `products[]` filter on the Claude API's `GET /v1/organizations/analytics/cost` selects product surfaces, so `products[]=claude_code` gives you Claude Code alone. The accepted values are `chat`, `chat_cowork_unified`, `claude_code`, `claude_console`, `claude_design`, `claude_in_chrome`, `claude_meetings`, `claude_tag`, `cowork`, `managed_agents_api`, `message_batches_api`, `messages_api`, `office_agent` and `science`.

Because the endpoint is in beta, send `anthropic-beta: analytics-usage-cost-2026-08-24`. Use an Admin API key or an API key with the `read:analytics` scope. Requests from organizations with HIPAA readiness enabled return a 400 error.